**Q: In the Python runner we built for a Claude API skill eval, what should happen after somebody edits the harness? Log a warning and carry on?**

A warning is not enough; the runner has to refuse to run. In a non-JavaScript runner, the harness-integrity gate is a sha computed over the runner file plus `_state.json.harness_paths`. When the current sha doesn't match the approved one, execution stops until the harness is re-approved.

Who re-approves is fixed as well. That decision is the human user's to give and never the AI agent's, exactly as with the `--approve-harness` flag on the skill's JavaScript `runner-scaffold.mjs`. An agent that edited a covered file should therefore stop and ask you, and should not clear the mismatch on its own.